**I've been clicking around the Zoom Marketplace trying to find what to use for the session name and the user's name in my Mac video app, and I'm coming up empty. Where are those supposed to come from?**

Both come from your own application. The macOS Video SDK reference in the partner-built Zoom plugin for Claude (GitHub repository anthropics/knowledge-work-plugins) marks the two variables as runtime values. `VIDEO_SDK_SESSION_NAME` is the session/topic identifier, and your app workflow generates it. `VIDEO_SDK_USER_NAME` is the display name shown in the session, and it is taken from the application user profile. The variables that the reference does locate in Zoom Marketplace are `ZOOM_VIDEO_SDK_KEY` and `ZOOM_VIDEO_SDK_SECRET`.